Every Friday afternoon, Marisol, who runs a small bakery supply business, pastes the same long request into Claude to get her weekly sales report. Twice she forgot, and once her laptop was shut in her bag on a train.

Scheduled tasks in Claude Cowork fit this routine. A scheduled task is recurring work that a person describes once and Claude then delivers on a schedule, such as a Friday report or a morning briefing. Marisol writes the report request one time and sets it for Fridays. Scheduled tasks can run in the cloud, so the report keeps arriving when her computer is off. The exception is a task that uses a folder or has **Require this computer** on, which needs the computer awake and Claude Desktop open.

When a partner asks for numbers on a Wednesday, she can also run the same task on demand.